The subagent model, the one called to handle each corpus part in Claude Managed Agents multiagent orchestration, influenced scores more than the orchestrator did on Anthropic's internal defect-search benchmark. Under Claude Opus 5.5, Claude Fable 5.1, or Claude Fable 5.2 as orchestrator at `high` effort, Claude Sonnet 5.5 subagents gave mean F1 between 0.825 and 0.833 for $139 to $172 USD per run. Claude Haiku 5.5 subagents under the same three orchestrators gave 0.677 to 0.716 for $47 to $88 USD. Subagents ran at their model's default effort.